An interactive fiction engine assembles its own Claude API requests on Claude Fable 5.1. Its author wants a checklist for deciding whether an upgrade is safe.

Claude Fable 5.2 and Claude Mythos 5.2 return a 400 error when a request fails the prefix check, which tests whether anything before a thinking block has changed. To be unaffected, the engine has to meet these conditions:

- `system` and `tools` stay the same for the whole conversation.
- `messages` only grows. No earlier message is changed, reordered, or removed.
- Each assistant turn goes back exactly as the API returned it, with every block in the same order.

The author finds that the engine deletes early scenes once a story gets long. That removes earlier messages, so it breaks the second condition. Code that changes the system prompt, tools, or history should be tested before switching from Claude Fable 5.1 or Claude Mythos 5.1.